Two columns are what Claude asks about when an uploaded CSV has unexpected headers: the one holding the payee name and the one holding the amount. The user is asked to identify both. Such a mismatch can happen because column names vary from one export to another. This instruction is the last step of the Desktop / CSV fallback, the procedure for unavailable connectors in the tax-season-organizer skill of Anthropic's small-business plugin.